An opening compliment about a prospect's business is so common that recipients recognize it, so it gets deleted from the draft. Three more quick tests apply to sales emails written in an owner's name: wording the owner has never used is removed, sentences the owner would not speak aloud are rewritten, and a message that would suit another company after swapping two words is judged not personalized. Together these are the fastest slop-test checks, which screen for machine-sounding copy, in outreach-composer, a skill in Anthropic's Small Business plugin.